Tool-name prefixes in Anthropic's small-business plugin differ according to how a connector is registered. A plugin-scoped tool takes the first form below, and a tool from the owner's own connector takes the second:

```
mcp__plugin_small-business_<server>__<tool>
mcp__<Server>__<tool>
```

Because both registrations can refer to the same product, the plugin's connector-neutrality file requires anything that matches on tool names to match both forms.